One acceptance of terms is enough for an eligible enterprise organization on Claude Platform to receive two offerings. The first is Enterprise Frontier Safeguards, for bringing storage and doing review in-house. The second is Enterprise Data Controls, a beta for disabling Anthropic Human Review, which falls under the organization's agreement with Anthropic (such as the Service Specific Terms, the Commercial Terms of Service, and the Internal use only terms). Acceptance happens in the Claude Console at platform.claude.com/settings/programs, the Programs page.